Sometimes Claude Code should wait for a human before it takes an action, and the right mechanism depends on who that human is. If the person running the session can approve, the action can be paused until they confirm it. If approval belongs to a different person, a release manager for instance, the action stays blocked until that person's approval has been recorded and can be found. Both behaviors come from a hook, a script that Claude Code runs ahead of Claude's action. The pause is the hook's ask outcome, which sits alongside allow and block.